An operations analyst asks Claude in Slack to post a weekly summary, and the post never lands. Claude explains that something about a permission got in the way, but the explanation matches none of the standard messages the support desk knows.

That is expected in Claude Tag when the missing `users:read` Slack permission blocks Claude while it is posting a message rather than replying. No fixed message exists for that case, and Claude describes the problem in its own words. The underlying error it relays reads: "message not delivered: Claude can't check this channel for guests because the Slack app is missing a permission (users:read); a workspace admin must reinstall Claude to grant it." The guest check runs under the **Restrict** or **Channel only** guest setting, and a Slack workspace admin fixes it by re-approving the app without uninstalling.